Someone on Claude's Free plan can ask for an artifact and get a document, a slide deck or a design without upgrading. Every plan includes that ability, the free one among them. The three kinds involved are called Claude Docs for documents, Claude Slides for decks and Claude Design for designs, and each opens as an artifact, meaning work Claude keeps open next to the chat on a page of its own.